**Q: We have dozens of files doing `import httpx`. Is there a single switch for moving to `anthropic` Python SDK 1.x without touching them all?**

For an application, yes. Version 1.x of the `anthropic` Python SDK moved its HTTP layer from `httpx` to `httpx2`, the maintained, API-compatible fork. Calling `httpx2.alias_httpx()` makes `import httpx` resolve to `httpx2` and `import httpcore` resolve to `httpcore2` for the whole process, so the imports in your other files need no editing.

```python
import httpx2

httpx2.alias_httpx()

import httpx  # httpx.Client is httpx2.Client
```

After the call, the two names refer to the same classes. The call has to run before anything imports `httpx` or `httpcore`, and it is meant for applications only. Libraries edit their imports.